Kofi is a freelance developer who works on a Mac and installs his command-line tools with Homebrew. A client has handed him a Rust codebase, and he would like code analysis for it in Claude Code while keeping to his usual way of installing software.

Anthropic's rust-analyzer-lsp plugin, found in the GitHub repository anthropics/claude-plugins-official, is a Rust language server for Claude Code that provides code intelligence and analysis. Its README gives a Homebrew route for installing rust-analyzer on macOS:

```bash
brew install rust-analyzer
```

One command in the terminal fits Kofi's habit. Homebrew is a listed option for macOS, although the method that the README marks as recommended is rustup, with `rustup component add rust-analyzer`.